A developer's desktop app runs a nightly dependency report on its own timer. It tells the agent that the message comes from a scheduled job, but the declaration seems to have no effect in the processes the app starts.

The Claude Agent SDK for TypeScript describes where a message came from with `SDKMessageOrigin`. Version 0.3.280 added an optional `fireReason` field to the task-notification form of that origin. It came with a condition: a local host's declared scheduled-task fire is honored only in a process that the host started with this environment variable:

```
CLAUDE_CODE_HOST_SCHEDULED_RUN=1
```

Her app is the local host, so it has to set `CLAUDE_CODE_HOST_SCHEDULED_RUN=1` when it launches the process for the nightly run. In a process started without it, the declared fire is not honored. Code reading `fireReason` should allow for the field being absent.